**Which EFS side effect reaches past the workspace where I enable it? We're in the Development Partner Program, if that's relevant.**

It's very relevant. Enabling Enterprise Frontier Safeguards (EFS) on a Claude Platform workspace turns off Anthropic Human Review, the review by an Anthropic team of what safety monitoring finds. Turning off Human Review in turn ends Claude Code data sharing in the Development Partner Program, and it does so for your whole organization. A single EFS workspace is enough to trigger this, even if your other workspaces leave EFS off. Let whoever manages your program participation know before the workspace is created or converted.